For twenty years a dockworker has watched the same scheduling headache waste hours on every shift, and no software company has ever addressed it. He knows the problem thoroughly but has no engineering background. Anthropic's "The founder's playbook: Building an AI-native startup" treats people in his position as central. It calls unblocking non-technical founders with subject matter expertise the most revolutionary result of AI as central infrastructure. The reasoning concerns who gets to start companies. When the founding pool expands beyond people with engineering backgrounds, the playbook argues, startups get built by people with radically different lived experiences. Those founders solve real problems that the traditional tech-founder pipeline never prioritized, or perhaps never even noticed. The dockworker's scheduling problem is the kind of neglected problem that argument describes.